A mobile developer named Tomás has an open pull request on GitHub that carries the `claude-pr-steward-watching` label. At claude.ai/code he asks for that pull request to be auto-fixed, and the request fails with this message:

```
PR Steward is already watching this PR.
```

The failure is expected. PR Steward, a Claude feature that works on GitHub pull requests, is watching this one, and a request to auto-fix a pull request that PR Steward watches fails. The wording above is what claude.ai/code shows.

If Tomás prefers auto-fix from a Claude Code cloud session, he takes two steps. He sets his own PR Steward option to **Off**, which covers his later pull requests in every repository, and he stops PR Steward on this particular pull request, because it is already being watched.